**Helm and Docker Compose side by side: checks after routing an MCP tunnel through a forward proxy**

A Claude Enterprise MCP tunnel stack is deployed with Helm or with Docker Compose. The checks that follow an HTTP forward proxy change are the same on both, but where you run them differs.

**Running `doctor`.** This tunnel client command shows how the client connects to Anthropic. Helm requires some patience: let the rollout end, confirm that the pod list holds no old pod, and then run `doctor` once per listed pod, with its name in place of `<pod>`. Swap in your install name if it isn't `mcp-tunnel`.

```bash
kubectl -n mcp-tunnel get pods -l app.kubernetes.io/component=gateway

kubectl -n mcp-tunnel exec <pod> -c tunnel-client -- \
  /tunnel-client doctor --config /etc/tunnel-client/config/tunnel-client-config.yaml
```

Docker Compose uses a different config path, and the command belongs in the deployment directory:

```bash
docker compose exec tunnel-client /tunnel-client doctor --config /etc/tunnel-client/config.yaml
```

**Fixing a missing proxy.** Suppose a `relay.anthropic.com` hostname lacks a `path` line naming the forward proxy. Give the tunnel client the proxy's address, which on Helm goes under `tunnel.client.extraEnv`. On either platform, also remove any `NO_PROXY` entry that matches the hostname, apply the change, and repeat `doctor`.

**Printing CA fingerprints.** After a setup token is revoked, the certificate authority (CA) fingerprint of every install of the tunnel is printed so that an Owner can compare it with the tunnel's page. A Helm install is addressed by its own name and cluster context. A Docker Compose install is addressed by its own deployment directory, and an added host uses the CA of its first host. Stopped installs count on both platforms, as do installs that share a cluster or host.